**Claude for nonprofits tutorials**

"Claude for nonprofits partnership guide for all users" and "Claude for nonprofits partnership success guide for admins" are the two nonprofit tutorials listed on Claude Academy's Claude product page. The guide for all users runs 2 minutes. The success guide for admins runs 4 minutes. Their titles show the difference in audience: one addresses every user, the other addresses admins.